**Stopping later mods and built-in behavior in Claude Code**

Sometimes a mod needs to handle an event entirely by itself, so that neither the mods after it nor Claude Code's own behavior gets a turn. An event's handlers form a chain that only advances when a hook calls `next`. Skipping that call and returning a result ends the chain at that hook. The returned value has to fit the particular event, because every event defines its own result shape; `{ deny: '...' }` is one for `tool.call`, and the type declarations give the rest. This way of short-circuiting the chain is called answering the event.